Sourcing work in the claude-for-manufacturing plugin produces two kinds of record, one for what a supplier offered and one for what the buyer chose. They are called the supplier bid and the selection record, and each gets written in full at the moment it is emitted. Both shapes are fixed in a single file, version 1 of the handoff contract `shared/contracts/supplier-bid.md`, which sits inside the plugin's folder in the GitHub repository anthropics/claude-plugins-official.